**How to set up morning meeting prep in a Claude Tag DM**

Claude Tag lets you work with Claude in a channel or in a direct message (DM). In a DM, Claude reads your own calendar, email and documents, which is what allows it to brief you ahead of each meeting and draft a recap of your week on Friday. These steps cover the daily briefing.

1. **Check that you can use DMs.** Direct messages with Claude run on a Claude account of your own in the organization. An Owner can also turn them off for everyone. If your first message gets no reply, ask your admin.

2. **Send one instruction.** A routine is standing work that you define by telling Claude once when to post and what to include. Ask for whatever you want to know before walking into a meeting, for example:

   > Each morning, post a prep note for every meeting on my calendar that day. Include what we last discussed and any open items.

3. **Read the notes as they arrive.** Claude posts one note per meeting on that day's calendar. Each draws on the calendar event, your email and Slack threads with the attendees, and your documents. You do not need to repeat the request, because the notes continue every morning until you change or stop the routine.

4. **Verify open items before you raise them.** A note reflects what existed when it posted. If it lists an unanswered question, open the thread or email that the note cites before bringing it up in the meeting. The other person may have replied in the hours since.